# Five mistaken assumptions about Claude's browser use tool

**"Anthropic hosts the browser."** It doesn't. The browser use tool on Claude Platform is a client toolset: Anthropic defines the tools, and your application carries out every call with its own browser automation. Nothing executes on Anthropic's side.

**"Each browser action needs its own tool definition."** One object in the `tools` array of a Messages API request covers the whole set, and it takes no `name`:

```json
{"type": "browser_toolset_20260801"}
```

That entry supplies 27 member tools by default, the individual actions Claude can call. Among them are `navigate`, `read_page`, `left_click`, and `screenshot`. Four further members become available only when you enable the optional members.

**"It is the computer use tool under another name."** The computer use tool operates through screenshots and coordinates alone and is meant for tasks that need a whole desktop. Browser use also offers screenshots and viewport coordinates, but it adds access to page structure: the accessibility tree, elements, forms, and tabs.

**"The tool is in beta."** The tool is stable. The beta label belongs to the browser toolset class in the Python and TypeScript SDKs. That class, or a partner's integration, is the recommended place to begin, and you can also process the tool calls yourself.

**"Stable means it works everywhere on the platform."** Claude Managed Agents doesn't currently offer it. The stable platforms are the Claude API, Amazon Bedrock, Amazon Bedrock (bedrock-runtime), Claude Platform on AWS, Claude Models on Google Cloud in both the Anthropic managed and Google managed forms, and Microsoft Foundry.